The Reviewer in Claude Science checks Claude's claims and figures against the code that ran and the output it produced. It is found in the chat's activity panel and is used after code runs. A user who wants to see how a particular number or figure was made can also ask Claude directly. Claude can make mistakes, so any result needs the user's own check before it is relied on.